**Python SDK, Claude Managed Agents: how do I swap in a new system prompt on an existing agent?**

Call `client.beta.agents.update` with the agent's ID, its current version and the new prompt. Here `agent` is the object returned when the agent was created, `AGENT_ID` is `agent.id`, and `V2_SYSTEM` is the string holding the new system prompt:

```python
agent = client.beta.agents.update(AGENT_ID, version=agent.version, system=V2_SYSTEM)
print(f"agent {AGENT_ID} now at v{agent.version}")
```

The `version` argument is the version you are updating from. The returned agent keeps the same ID and carries the new number, so updating v1 gives you v2. Be aware that callers who create sessions with the bare agent ID instead of a pinned version start using the new prompt on their next session.